**Stages of an organization-wide Claude rollout**

*Is there a standard sequence for rolling Claude out to a whole company? Can I start on it today?*

A typical rollout has three phases. Phase 1, Pilot, validates your configuration and produces the first proof points with a small group of champions (power users who drive adoption among peers). Phase 2, Expansion, turns those proof points into department-level adoption. Phase 3, Scale and Monitor, reaches the remaining departments and moves you from launch mode to an operating rhythm.

Check one prerequisite before starting: the phases assume you have completed the Setup and Configuration steps in the Claude Enterprise Administrator Guide. The pace is yours to adapt to your organization.